The introduction template in the cookbook-audit style guide (anthropics/claude-cookbooks) places learning objectives under a bold heading and gives each bullet the same shape: an action verb, a specific capability, and a context or constraint. A fourth bullet for an advanced outcome is optional, and the template ends with 1-2 sentences on extending the pattern to other use cases.

```
**By the end of this cookbook, you'll be able to:**
- [Action verb] [specific capability] [context/constraint]
- [Action verb] [specific capability] [context/constraint]
- [Action verb] [specific capability] [context/constraint]
- [Optional 4th point for advanced outcome]

[1-2 sentences: How this pattern extends to other use cases]
```